**The stack's Events tab during EFS storage setup**

The **Events** tab of your stack in the AWS CloudFormation console shows why a deploy for Enterprise Frontier Safeguards (EFS, in beta) customer-owned storage failed, for failures other than an `Fn::Select` error. As an alternative, run the two read-only commands that the Claude Console's **Create in AWS** step shows below the deploy command. If the reason still isn't clear, send all of the output to your Anthropic account team. Don't add `--debug` to any command, because debug output can include your AWS session token.